Claude Haiku 5.5 and Claude Haiku 4.5 are the Haiku models supported by Enterprise Frontier Safeguards (EFS) for customer traffic on the Claude API and Claude Models on Google Cloud (Anthropic managed). This support is in beta on the Messages API. EFS for customer traffic serves companies that provide Claude to their own customers, letting eligible customers use supported models while their safety data stays in a bucket the company or customer holds.